A business student writing a paper on AI in call centers wants an example of a vendor that has been in the field for years and has since built its product on a large language model. ASAPP is one such company. According to Anthropic's Claude Platform case study, ASAPP has worked for over a decade to transform contact centers using AI, and it uses Claude, Anthropic's model, to power its AI-driven customer service solutions. Among them is GenerativeAgent, ASAPP's automated agent that converses with end customers and that businesses can instruct on how to help solve customer problems. The case study describes the purpose as letting businesses deliver efficient, personalized help, and it says ASAPP accesses Claude in Amazon Bedrock.